A research group leader at a biotech company knows which guesses could sink his project, but he has no concrete tests that would tell the team to continue or quit.

Phase 6 of the risk assessment skill in Anthropic's Bio-Research plugin, Go/No-Go Experiment Design, tells Claude to help design such tests for the top 3 highest-risk assumptions. A go/no-go experiment is one whose result decides whether the work proceeds. Each design specifies six things:

1. **The Question:** exactly what is being tested.
2. **The Experiment:** the most direct test possible, even if crude.
3. **Success Criteria:** the result that means "go".
4. **Failure Response:** the result that means "pivot" or "stop".
5. **Timeline:** how soon it can be run.
6. **Resources:** what is needed.

He ends with three designs, each stating its "go" result and its "pivot" or "stop" result before the experiment is run.